**Q: Claude Code just generated a report and a screenshot for me. Can it send those over to the Claude app so I can open them there?**

Yes, through the built-in `SendUserFile` tool. It delivers files from the session, such as a generated report, a diagram, or a screenshot, to the Claude app, and Claude can add a caption if one is useful. The tool needs one of three setups: the desktop app, Remote Control, or a cloud session. Two details are worth knowing beforehand. When you use Remote Control or a cloud session, the files travel through Anthropic-hosted infrastructure. And if you run Claude Code on a third-party provider, `SendUserFile` is off in most sessions.